**A batch request that runs past the default timeout**

Seeing a Claude batch request continue beyond the default server timeout is not a fault when the Resumable Messages beta is enabled, because in a Message Batch the request might go on rather than stop there. A pause is also possible, and it needs no special handling beyond the usual resume steps. Developers can't adjust this with their own value, since batch requests may not include `server_timeout_minutes` (Java, PHP: `serverTimeoutMinutes`; C#, Go: `ServerTimeoutMinutes`).